On the train home from Code with Claude 2026, a freelance developer wants to try on her own project what she just practised on sample data. Anthropic's "Agents that remember" workshop, whose materials are unmaintained sample code in anthropics/cwc-workshops, ends with a take-home exercise for this.

The exercise has three steps in her own domain. She creates a memory store, the persistent filesystem that an agent reads and writes across sessions. She attaches it to her agent on Claude Managed Agents, which happens when a session is created. Then she runs Dreaming, the batch job that distills transcripts into a new store, over her last week of sessions.

The workshop points to two documentation pages: memory stores at https://platform.claude.com/docs/en/managed-agents/memory and Dreaming at https://platform.claude.com/docs/en/managed-agents/dreaming.